**Q: If I queue a huge batch, will it eat the rate limit my live Claude chat app depends on?**

Usage of the Message Batches API has no effect on your Messages API rate limits, so the batch won't reduce what your app's synchronous calls are allowed.

Batching is not unlimited, though. The Message Batches API has two kinds of limits of its own. One is a rate limit based on the HTTP requests you make to it. The other caps how many requests can be awaiting processing. Plan large submissions against those batch-specific limits, separately from the limits on your real-time traffic.